**Q: Can I line up Anthropic's Chartography numbers for Managed Agents against the public leaderboard?**

No, they only compare with one another, across the configurations Anthropic ran. Chartography is Surge AI's 100-question chart-reading set. Anthropic's implementation runs it with tools on Claude Managed Agents and has Claude Sonnet 4.6 do the grading in place of the reference judge, which breaks comparability with the published leaderboard. The Chartography results in the Claude Opus 5.5 system card don't line up either, since those use another grader and `max` effort. Even within Anthropic's own configurations, treat small gaps cautiously: repeated runs differed by as much as 10 points.